A chess coach runs group lessons over Zoom and has asked a freelancer for a Windows tool that analyzes the camera pointed at his board while the students appear as usual.

Applying computer vision to one participant's feed while showing others normally is one of the hybrid use cases in the Meeting SDK (Windows) skill of the partner-built Zoom plugin (anthropics/knowledge-work-plugins). Hybrid means pairing `ICustomizedVideoContainer`, where the SDK renders the main meeting window efficiently and easily, with `IZoomSDKRenderer`, which supplies raw frames for specific participants. The skill's other use cases are capturing raw frames at the same time for recording with watermarks, and popping one participant out into a custom-rendered window.

Raw pixel access and custom filters or effects apply to the selected users. The freelancer would call `createRenderer()` and `subscribe()` for the board camera's participant and leave the students to SDK rendering.